**Q: I have Claude for M365 working between an Excel workbook and a PowerPoint deck. Since those are different programs, can one really slow the other down?**

It can. Other Office apps run in their own processes, but they share the same CPU and memory on your computer. Office starts to monitor add-in memory when the device passes 80% memory use, and when CPU or memory runs short, waits grow and Excel can stall or crash. When Claude for M365 works across Office apps, ask it to finish in one app before it moves to the next, for example by completing the workbook changes before it begins on the slides.